An IT director, Gareth, wonders whether staff can set up their own separate Claude accounts with a work address, and whether they can bring others in by email. These are two different settings in the Claude Compliance API response of `GET /v1/compliance/organizations/{organization_id}/settings`.

`organization_creation_blocked` ("Restrict organization creation") reports whether people with an email address on a verified domain are blocked from creating organizations, including personal accounts. It describes the whole parent organization, is returned only to API keys that are not restricted to a single organization, and is true only while the parent organization has a verified domain. If Gareth's key is restricted to one organization, he will not see it.

`member_invites_enabled` ("Member invites") separately reports whether members can invite people by email.